`label` gives an eval metric its display name in `_state.json`, the state file of the `/claude-api build-eval` workflow for Claude apps. It should be 14 characters or fewer. The legend in the full report viewer has limited width, and anything longer is truncated with an ellipsis. "precision" and "specificity" both fit within the limit. Units, qualifiers and definitions do not get packed into the label; their place is `metrics.md`.